A business that sells things has customers using its app and staff working in its back office, and each group can be given its own agent built on Claude. For customers there is a shopping agent that gets embedded in the app; for staff there is a merchant agent that helps run back-office work. Both come from the project called Claude Commerce Agents, whose code lives on GitHub at anthropics/commerce-agents.